**Setting up Claude WIF on a self-managed cluster. Who counts as the "issuer" here, and does adding SPIRE later change it?**

On self-managed Kubernetes, the OIDC issuer for Claude API Workload Identity Federation (WIF) is your cluster's own API server. The issuer is the party whose URL appears in each token's `iss` claim. Read that URL from the cluster's discovery document:

```bash
kubectl get --raw /.well-known/openid-configuration | jq -r .issuer
```

The command prints the URL that you register with Anthropic.

SPIRE does change it. In a cluster running SPIRE, the issuer is the SPIRE OIDC Discovery Provider rather than the API server. In that case, follow the WIF with SPIFFE setup instead of the plain Kubernetes one.